A linter rule in a laundromat-booking chatbot's repository raises a warning on any model ID containing `@`, on the theory that a date suffix marks an outgoing model. It keeps flagging the line that selects Claude Haiku 4.5.

That warning is a false alarm. On Claude Models on Google Cloud (Google managed), Claude Haiku 4.5 has the ID `claude-haiku-4-5@20251001` and is not marked deprecated. It is the one exception among the listed models: every other ID with an `@` date suffix belongs to a deprecated model, namely Claude Opus 4.5, Opus 4.1, Opus 4 and Claude Sonnet 4.

The developer should exempt that ID from the rule and leave the date in place, since it is part of the ID. The only other Haiku model listed is Claude Haiku 5.5, whose ID, `claude-haiku-5-5`, has no suffix.